Every Claude plan includes an artifact type for the product that previously ran as its own site at claude.ai/design. That product is Claude Design. Anthropic announced the change in its claude.com changelog on December 1, 2026, stating that "Claude Design now lives inside Claude as an artifact type on every plan." Its home is therefore Claude itself rather than a separate site.